**`external_key_id` in Update Workspace**

`external_key_id` is the ID of the customer-managed encryption key (CMEK) configuration to use for a Workspace. It is an optional string in the body of Update Workspace (`POST /v1/organizations/workspaces/{workspace_id}`), in the Claude API's beta organization API. Once it is set, data stored for the Workspace is encrypted with the referenced key. Key configurations are created with the External Keys API, and CMEK must be enabled for the organization. The field is write-once: an attached key cannot be detached or replaced.

```json
{ "external_key_id": "<key configuration ID>" }
```